**Doesn't `.env` always win over shell variables? My self-hosted Claude Managed Agents Compose server keeps failing its `upstream` readiness check even though the key in the file looks right.**

It's the other way around here: when your shell also sets `ANTHROPIC_API_KEY`, Compose takes the shell's value. A failed `upstream` check in a `not_ready` answer means the Claude API rejected the Claude API key that the server presented, and that may be your shell's key.

Confirm that `ANTHROPIC_API_KEY` in `.env` is correct, then clear the shell's copy and bring the stack up again in your `docker compose` terminal:

```bash
unset ANTHROPIC_API_KEY
docker compose up -d
```